**Q: Never written a grading rubric in my life. Does that mean outcomes in Claude Managed Agents aren't for me?**

Having no rubric yet isn't a reason to skip outcomes. Draft a starter from your job description, label it as a starter, and tune it afterwards.

The way an outcome works tells you how to write it. In Claude Managed Agents, the harness grades the agent's work against the rubric and iterates on it, so every criterion has to be explicit and gradeable independently of the others. Go through the description and turn each requirement into something checkable. "A CSV with a numeric `price` column per SKU" qualifies because it names the format, the column and its type. "A good report" fails because it gives the grader nothing specific to check.